What should the prompt say? Mei, who builds an interview-prep coach on the Claude API, already has her long sessions flattened into a plain-text transcript and wants a short version that her coach can carry on from.

She is hand-building compaction, the replacement of a long conversation by its summary. The Python sample in the Claude Cookbook (published March 20, 2026) does the summarizing with one `client.messages.create` call limited to 1,024 output tokens:

```python
resp = client.messages.create(
    model=model,
    max_tokens=1024,
    messages=[
        {
            "role": "user",
            "content": (
                "Summarize the following agent transcript, preserving key "
                "decisions, facts learned, and open threads. Be concise.\n\n"
                f"<transcript>\n{transcript}\n</transcript>"
            ),
        }
    ],
)
```

The instruction names three things to preserve: key decisions, facts learned and open threads. The transcript follows inside `<transcript>` tags. What a summary retains depends on this prompt, and overly aggressive compaction can lose subtle context whose importance only shows later.